**The "Delete Account" control in consumer Claude accounts**

"Delete Account" is the control that removes a consumer Claude account, meaning Claude Free, Pro or Max, including accounts on those plans that use Claude Code. To reach it, log in, click your initials or name in the lower left corner, choose "Settings," and then choose "Account." Clicking "Delete Account" brings up prompts to follow. On Pro or Max, the subscription must be cancelled and must have lapsed before this step. The deletion is permanent.